**Q: How do I connect an event in my Activity Feed to its entry in the Access Transparency log?**

Read `transparency_log_leaf_index` on the `anthropic_access` activity. This integer is the event's position in your organization's transparency log, a beta feature that keeps an append-only, signed record you can verify independently of Anthropic's serving systems.

Counting is zero-based, so the first leaf has index 0 and this value marks the 42nd:

```json
{ "type": "anthropic_access", "transparency_log_leaf_index": 41 }
```

The field is present whenever the event has a leaf in the log and absent otherwise. Test whether the field exists rather than whether its value is truthy, because 0 is a valid position.